`Anthropic\Beta\Agents\BetaManagedAgentsURLMCPServerParams` describes an MCP server that a Claude Managed Agents agent reaches by URL. In the Claude PHP SDK it is built with `::with()`, given a `name` and a `url`, and placed in the `mcpServers:` array of `$client->beta->agents->create()`, a beta call. No credentials are passed to it; auth belongs in a vault attached to the session. This form of `::with()` needs PHP SDK 1.0.0 or later, since earlier versions require a `type:` argument on most `::with()` calls.

```php
mcpServers: [
    BetaManagedAgentsURLMCPServerParams::with(
        name: 'github',
        url: 'https://api.githubcopilot.com/mcp/',
    ),
],
```